Before running an unfamiliar setup command, a cautious IT administrator at an accounting firm wants to know exactly what it will put on disk.

The command is `init_skill.py`, which the skill-creator skill in Anthropic's financial-services repository uses to start a new skill, a package of instructions and resources for Claude:

```bash
scripts/init_skill.py <skill-name> --path <output-directory>
```

According to the guide, the script does four things. It creates the skill directory at the specified path. It generates a SKILL.md template with proper frontmatter, the YAML metadata at the top of the file, and TODO placeholders. It creates example resource directories named `scripts/`, `references/`, and `assets/`. It also adds example files in each directory that can be customized or deleted. After initialization, the administrator customizes or removes the generated SKILL.md and example files as needed.